The when-to-run line in a Claude Managed Agents (beta) system prompt tells an agent with dynamic workflows which tasks deserve a workflow run. A good one is written in the agent's own domain and covers both sides: the large jobs that call for a run and the small ones the agent handles alone. For a code agent:

```text
When asked to scan a whole repository, start a workflow run. Review one or two files yourself, without a run.
```

It should never read "always use a workflow run", since each agent in a run consumes tokens.